**Deprecated gateway-only sign-in keys in Claude Desktop**

`inferenceCredentialKind: "interactive"`, together with `inferenceGatewayOidc` and `inferenceGatewayOidcAuthFlow`, is the gateway-only spelling of identity-provider sign-in for third-party (3P) deployments of Claude Desktop. Version v2.7032.0 (2026-09-22) deprecated these spellings when it added `inferenceCredentialKind: "external-idp"` with the shared `inferenceIdpOidc` and `inferenceIdpAuthFlow` keys, which serve the gateway and Bedrock providers. The deprecation has no end date, and the older spellings keep working.